A financial advisor who runs a small practice already uses Claude for drafting and wants to know whether any add-on was built with her line of work in mind. Browsing the Claude marketplace, she finds the listing for Jump, which carries the tagline "Trusted AI for advisors & financial professionals". The listing describes Jump as the #1 AI platform for advisors and financial professionals. That ranking is the listing's own claim about the product. What the listing offers is the Jump connector, which links Claude to a user's Jump account so that Claude can read the meeting data, contacts and documents held there. To set it up, she uses the "Add to Claude" button on the Jump listing.